Amara, a logistics analyst, has built a neat example of Claude using tools and wants to share it with other developers for the first time. Adding a new cookbook to Claude Cookbooks (anthropics/claude-cookbooks) takes four steps, according to the repository's CLAUDE.md.

1. Create the notebook in the appropriate directory. For tool use and integration patterns, that is `tool_use/`.
2. Add an entry to `registry.yaml` with title, description, path, authors and categories.
3. Add author info to `authors.yaml` if the contributor is new.
4. Run quality checks and submit a PR (pull request).

The third step is conditional. It applies to Amara because she is a new contributor. For the fourth, the repository's rule is to run `make check` before committing. The README also asks contributors to review existing issues and pull requests to avoid duplicating effort.